`*url.Error` is the type to look for when the Anthropic Go SDK can't connect to the Claude API. Find it with `errors.As`; it might wrap a `*net.OpError`. This is one example of a general rule in the SDK: `*anthropic.Error` represents non-success statuses that the API returns, and errors that don't come from the API have other types.

```go
var urlErr *url.Error
if errors.As(err, &urlErr) {
	var opErr *net.OpError
	if errors.As(urlErr, &opErr) {
		fmt.Println(opErr)
	}
}
```